After his company replaced its AWS keys, Omar, an operations administrator, updated only the secret in the connection that Claude uses and left the other fields alone. Now every request comes back from AWS with `SignatureDoesNotMatch`.

On a Claude Tag custom connector with the **AWS SigV4** credential type, Agent Proxy signs each outbound request with the stored credential. `SignatureDoesNotMatch` means that the request AWS received doesn't match the one Agent Proxy signed. One thing to check is whether the access key ID and the secret access key belong to the same IAM identity. The form is write-only, so a partial update like Omar's can leave the values mismatched.

The fix is to re-enter the access key ID, secret access key and session token together (the token is needed only for temporary AWS STS credentials). If the error persists, Omar should check for a proxy or gateway of his own between Anthropic and AWS.